Anthropic's `browser-use-demo` quickstart runs its browser in a containerized environment, and its README attaches cautions despite that isolation. Users are told not to enter personal credentials or sensitive information, because the project is a demonstration tool. They are also told to be cautious about the websites they visit, since some sites may have anti-automation measures. The demo belongs to the `claude-quickstarts` repository.